# The Claude Files API: Create Once, Use Many Times

An application that asks Claude several questions about the same report would ordinarily send that report's content with every request. The Claude Files API removes the repetition. A developer uploads the file a single time to Anthropic's secure storage and gets back a unique identifier, the `file_id`. Later Claude API requests carry that identifier in place of the content.

Four kinds of operation make up the API:

1. **Upload** places a file in storage and returns its `file_id`.
2. **Reference** points a Messages request at a stored file by its `file_id`.
3. **Download** retrieves files that skills or the code execution tool created.
4. **Manage** covers listing, retrieving and deleting files.

In the Messages API, the reference sits inside a content block, which is one of the typed pieces that make up a message. Three block types accept a `file_id`: `document`, `image` and `container_upload`. PDFs and plain text go in a `document` block, pictures go in an `image` block, and a `container_upload` block sends a file to the code execution tool.

That last pairing is where the Files API is particularly useful. Datasets and documents go in as inputs to the code execution tool, and outputs such as charts come back by download. A sales dataset can be uploaded once, referenced in several analysis requests, and each chart that the tool produces can then be fetched.

The Files API has stable status on four platforms: the Claude API, Claude Platform on AWS, Claude Models on Google Cloud (Anthropic managed), and Microsoft Foundry (hosted on Anthropic).